An operations lead has drafted a Claude Code command that asks where to deploy, and her list has grown to nine targets plus a final "something else" entry. She wonders how many to keep.

For AskUserQuestion, the tool that lets a command prompt the user with choices, the command-development skill in the plugin-dev plugin (anthropics/claude-plugins-official) recommends 2-4 options per question. Its interactive-commands reference says not to overwhelm the user with too many choices and to group related options. It also notes that an "Other" option is provided automatically, which lets users give custom input.

She therefore deletes her hand-written "something else" entry and groups the nine targets into no more than four. The reference's deployment example has four: AWS, GCP, Azure and Local. A colleague whose target is not listed can choose "Other" and supply it.